Before his podcast-recording bot can join anything, Tomás has to hand the library a set of startup settings, and he wants a working set to copy.

The Zoom plugin's session-join example for the Zoom Video SDK on Linux passes these settings in a `ZoomVideoSDKInitParams` structure. It points the domain at `https://zoom.us`, turns logging on with the file prefix `bot`, and sets `enableIndirectRawdata` to false. All three raw-data memory modes, for video, share and audio, use the same heap value:

```cpp
ZoomVideoSDKInitParams init_params;
init_params.domain = "https://zoom.us";
init_params.enableLog = true;
init_params.logFilePrefix = "bot";
init_params.videoRawDataMemoryMode = ZoomVideoSDKRawDataMemoryModeHeap;
init_params.shareRawDataMemoryMode = ZoomVideoSDKRawDataMemoryModeHeap;
init_params.audioRawDataMemoryMode = ZoomVideoSDKRawDataMemoryModeHeap;
init_params.enableIndirectRawdata = false;

ZoomVideoSDKErrors err = video_sdk_obj->initialize(init_params);
```

Tomás makes this call after creating the SDK object and before adding his listener.